Notice comes before rerouting when a vendor on the Claude API decides that one of its customers will go back to 30-day retention. The vendor keeps two workspaces, and switching this end customer's requests to the 30-day retention one is the second action, taken once the customer has been informed. That order, inform and then move, is the procedure to stop offering zero data retention (ZDR) to an end customer.